Imagine a nightly agent job that was paused for three days. Will it make up the three nights when it resumes? In Claude Managed Agents (beta) it will not: a scheduled deployment, which starts sessions on a cron schedule, never backfills the triggers it missed while paused. It picks up at the next occurrence on its schedule. The operation that resumes it is unpause, written in the Python SDK as:

```python
client.beta.deployments.unpause(deployment.id)
```